**Q: On the first browser error I `break` out of my loop and send Claude whatever results I have so far. That satisfies "stop on failure," doesn't it?**

Half of it. Stopping execution is right: with the Claude API's browser use tool (`browser_toolset_20260801`), a supported model such as `claude-opus-5-6` plans a batch of calls in one turn on the assumption that each earlier action succeeds. If the click on a field failed, the typing planned after it shouldn't run. A `break` also drops the answers, though, and the API rejects a request that leaves any call unanswered. Set a flag at the first failure and keep iterating. Skip each remaining action but still return its `tool_result`, with `is_error: true` and `Not executed: an earlier action in this turn failed.`